**Editing Attribute mappings in the Claude SCIM app**

Attribute mappings in the Claude SCIM app control which Microsoft Entra ID field SCIM sends to Claude. To correct an SSO/SCIM email mismatch (Enterprise plans and Console organizations using SCIM):

1. Under Enterprise applications, find the Claude app with a Provisioning section, not the SSO/OIDC app.
2. Click Provisioning → Edit provisioning → Attribute mappings.
3. Edit the `emails[type eq "work"].value` row and set its Source attribute to what SSO sends, typically `mail`.
4. Check the `userName` mapping and update it if needed.
5. Click "Save."

Restart provisioning afterward.